It is Monday morning, and a DevOps engineer at a regional bank's software arm has a ticket to stand up the central server that will manage the team's Claude Code logins and settings. He needs the server-side steps in order.

The server is the Claude apps gateway, the self-hosted control plane Anthropic introduced on June 29, 2026. Anthropic gives three deployment steps:

1. Download the Claude Code CLI binary, since the gateway ships inside the same `claude` binary developers install.
2. Point `gateway.yaml` at the OIDC (OpenID Connect) issuer and at the upstream credential.
3. Register one OIDC app in the Identity Provider (IdP).

The issuer and app registration let the gateway authenticate developers, and the upstream credential lets it route inference. Rolling it out to client machines is a separate step that uses `managed-settings.json`.